Scope selection for a Compliance Access Key, the Claude Enterprise credential for the Compliance API, follows one rule: choose the smallest set that the integration needs. A pipeline that only reads the Activity Feed gets `read:compliance_activities` alone. When a workflow both reads and deletes, the permissions are split across two keys with separate scopes. With `delete:compliance_user_data` kept off the read key, a leak of that key cannot be used to delete data.